**Q: Our analysts want to use Claude on client security engagements. Clients would only get the final report from us and never touch the model. How does the Cyber Verification Program treat that?**

Anthropic's Cyber Verification Program (CVP) calls this a managed service: your staff use Claude to do security work for a customer, and the customer receives only finished deliverables that your staff reviewed. The customer never prompts the model or sees its raw output.

Applications for managed services are being accepted. Once your organization is approved for a CVP tier, apply in the Verification Portal with these ready:

- how the service runs, who operates the model, and what customers receive
- a security contact
- the name and title of the company officer who signs off

Each service needs its own approval.